The dcf-model skill in Anthropic's financial-services repository warns of a merged-cell pitfall in Office JS, the JavaScript API used inside Excel. Calling `.merge()` on a range and then setting `.values` on it throws `InvalidArgument: The number of rows or columns in the input array doesn't match the size or dimensions of the range`, because Office JS still reports the range's original dimensions. The skill's fix writes the top-left cell first, then merges and formats:

```js
ws.getRange("A7").values = [["MARKET DATA & KEY INPUTS"]];
const hdr = ws.getRange("A7:H7");
hdr.merge();
hdr.format.fill.color = "#1F4E79";
hdr.format.font.bold = true;
hdr.format.font.color = "#FFFFFF";
```